**Q: We run on Claude Platform on AWS. Do I just send my Anthropic API key as a bearer token to fetch a skill, the way I would on `api.anthropic.com`?**

The AWS form of the beta Get Skill request authenticates differently. It signs the call with SigV4 (AWS request signing) through curl's `--aws-sigv4` option, supplies your AWS access key ID and secret with `--user`, sends the session token in `x-amz-security-token`, and names the workspace in `anthropic-workspace-id`. The host is regional too:

```bash
curl https://aws-external-anthropic.$AWS_REGION.api.aws/v1/skills/$SKILL_ID \
    -H 'anthropic-version: 2026-10-21' \
    --aws-sigv4 "aws:amz:$AWS_REGION:aws-external-anthropic" \
    --user "$AWS_ACCESS_KEY_ID:$AWS_SECRET_ACCESS_KEY" \
    -H "x-amz-security-token: $AWS_SESSION_TOKEN" \
    -H "anthropic-workspace-id: $ANTHROPIC_AWS_WORKSPACE_ID"
```

`$AWS_REGION` appears twice, once in the hostname and once in the signing string.